**Q: Unknown email vs. wrong password: same login error in the auth sample from Anthropic's "Scaling agentic coding across your organization" guide?**

Yes, both cases produce the same error. The `login` method of the guide's sample `AuthSystem` class, shown as Claude Code's response in the test-driven development example, handles them like this:

```python
user = self.db.get_user_by_email(email)
if not user:
    raise AuthenticationError("Invalid credentials")

# Verify password
if not self._verify_password(password, user.password_hash):
    raise AuthenticationError("Invalid credentials")
```

When the credentials are correct, `login` returns a dictionary with `success` set to `True`, an `access_token`, a `refresh_token`, and a `user` entry that holds the user's `id` and `email`.